Back-cover blurbs for a self-publishing platform are drafted by Claude. A reworded prompt comes in a sliver under the old prompt's cost, and the developer wants to ship it as a saving.

A sliver does not pass the cost-margin gate. In an eval-driven cost-reduction search, a candidate must be strictly cheaper beyond a margin that was registered in advance, before round 1. Cost must also be measured at the stated pricing basis: which price sheet applies, whether the figure is cache-adjusted, and whether prices are promotional or standard. The same run's reported cost can diverge severalfold across bases.

The developer therefore fixes a margin and a basis first, then prices both prompts on that basis. If the new prompt is cheaper but inside the margin, it is not adopted. Clearing the margin still leaves the quality-band and mechanism gates to pass.